**Q: I'm new to Azure. To connect the Claude Word add-in to our Foundry resource, is an API key the only way in? Where do I even find it?**

A key is one of two options. On the Foundry direct connection path, Claude's Office add-in calls your organization's Microsoft Foundry resource directly, and it can authenticate in either of these ways:

- **Keyless:** the add-in uses each user's own Microsoft Entra ID token. This option needs your own Entra app registration and a role assignment for users on the resource.
- **Resource API key:** the add-in uses the key that belongs to the Foundry resource.

To find the key, open Azure Portal, go to your Foundry resource, open Keys and Endpoint, and copy KEY 1. You choose one credential path, not both.